**Can my handler return right after sending `"allow"`?**

*In our Claude Managed Agents service (Python), a teammate says the confirmation hands a custom tool call over to Anthropic's side, so the handler can return once it's posted. True?*

Your teammate is mistaken. A `user.tool_confirmation` with `"result": "allow"` records the approval, but a custom tool is executed by your client. After confirming, the handler must run the tool and post a `user.custom_tool_result` for the same `event.id`:

```python
output = call_tool(event.name, event.input)  # your own function
client.beta.sessions.events.send(
    session.id,
    events=[{
        "type": "user.custom_tool_result",
        "custom_tool_use_id": event.id,
        "content": [{"type": "text", "text": output}],
    }],
)
```

Watch the key if you copy from the confirmation code. The confirmation puts the ID of the `agent.custom_tool_use` event in `tool_use_id`, while the result puts that same ID in `custom_tool_use_id`.